Players of a text-adventure game notice nothing wrong, but its developer sees that a long rulebook and the whole story so far are billed at full input price on every move. On the Claude API, prompt caching is the first cost lever to try: repeated context at the start of a request is read from a cache and billed at the model's cache-read rate. In Anthropic's tests it cut cost by a factor of 4.8 to 7.2 on a research agent and by 83% to 86% on a small triage agent, with no quality cost and faster responses.

After turning it on, the developer checks each response's `usage`. If `cache_read_input_tokens` is small next to `input_tokens` plus `cache_creation_input_tokens`, the developer should confirm that caching is engaged and that the prefix stays the same between requests.